EULER's listing in the Claude marketplace describes what partners themselves can do with the plugin. According to that listing, partners can register deals through EULER. They can also access live data across their pipeline, enablement, certifications and payouts, a list that the listing closes with "and more." EULER is a plugin for managing a partner program and accessing a Partner Data Lake with Claude.